Commodity and catalog items may have no drawing at all, and that gap does not halt sourcing: the request is built from the specification instead. A missing standard set of quality clauses does not halt it either. Claude falls back to whatever clauses appear on the part's current record and marks them **unverified**. These two fallbacks are part of the degradation table in the `supplier-escape-to-alternate-source` skill of Anthropic's Claude for Manufacturing plugin.